Checking diligence files for completeness is a front-office use case for Claude in Anthropic's guide "The AI Investment Firm." Before an idea or a deal reaches committee, Claude reads the associate's diligence file against the firm's checklist and its past deals. It then lists what is missing, thin or unsupported, and the partner's review starts from that list.